# Code review: a Claude Code plugin maintenance script

This Bash script is meant to run unattended, with stdin not attached to a TTY (an interactive terminal). The plugin `formatter` is a command-source plugin, whose marketplace declares an install command.

```bash
set -e
claude plugin disable --all --scope user
claude plugin enable formatter
claude plugin update formatter@my-marketplace
```

**The disable line.** `-a`/`--all` can't be combined with `--scope` or with a plugin name, so remove `--scope user`. Keep `--all` itself: with neither it nor a name, the command prints `Please specify a plugin name or use --all to disable all plugins` and exits `1`. `--all` turns off installed and synced plugins, but it skips those your organization requires and their dependencies.

**The enable line.** If `formatter` is already on at the resolved scope, this prints `Plugin "formatter" is already enabled` and exits `1`, which stops a `set -e` script. Add `--json`. On `enable`, `disable`, and `update` it prints one JSON object on the last line of stdout, in the format `claude plugin install --json` uses. The already-enabled result has `"failureCode": "already_in_goal_state"` and `"alreadyInGoalState": true`.

**The update line.** Add `-y` (`--yes`), which accepts a changed install command without the prompt. It is required when stdin or stdout isn't a TTY, unless `--accept-command` is passed. Being up to date needs no special handling: the command prints `formatter is already at the latest version (1.0.0).` and exits `0`, unless it retries the plugin's dependency install and that install fails.

Revised:

```bash
set -e
claude plugin disable --all
out=$(claude plugin enable formatter --json) ||
  echo "$out" | tail -n 1 | jq -e '.alreadyInGoalState == true'
claude plugin update formatter@my-marketplace -y
```